**`HttpRequest.body()`, `CredentialSource.detail()`, and `RequestOptions` in Java SDK v3**

`HttpRequest.body()` and `CredentialSource.detail()` keep their names in v3 of the Anthropic Java SDK but return an `Optional`, as do `filename()` and `mimeType()` on `McpResourceFile`. Five `RequestOptions` getters return an `Optional` and are also renamed without `get`: `responseValidation()`, `timeout()`, `followRedirects()`, `fallbackState()`, and `openTelemetry()`. In v2 all nine returned the value itself, or `null` if none existed.

```java
Optional<String> filename = file.filename();
if (filename.isPresent()) {}
```